**Limiting a smart report to one set of members**

An organization on a Claude Enterprise plan that uses SCIM directory sync can bring in groups from its identity provider (IdP) and then focus a usage analysis on one of them. Building groups by hand under Organization settings > Groups also works. In either case, groups that use role-based permissions become a filter for smart reports, the feature that reports on a team's use of Claude.